**Why a browser member can be missing from the served schema**

If a browser member such as `javascript_exec` or `file_upload` has been disabled for a beta Claude Messages API request, it does not remain in the tool schema served to the model: disabled members are taken out of it. The model gets the browser family's tool minus those members. The disabling happens through `configs`, the optional object of per-member overrides on the `tools[]` entry whose `type` is `browser_toolset_20260801`.